A 401 or signature error in a Zoom Meeting SDK Web Component View app points to three candidates: the claims in the backend-generated signature, time skew, or mismatched app credentials (the Meeting SDK app's Client ID/Secret). The entry reads "401/signature errors -> backend signature claims/time skew/app credentials mismatch." It opens the fast decision tree, step 7 of the preflight runbook that comes with the Zoom plugin in Anthropic's knowledge-work-plugins GitHub repository.